A podcast producer reads through her inbox every morning and compiles a longer overview at the start of each week. She set phone alarms to remind herself, and she wants her mail assistant to do both jobs on time instead.

The email-agent demo in anthropics/claude-agent-sdk-demos (Claude Agent SDK, TypeScript) runs time-based listeners, meaning scripts whose `config.event` is `"scheduled_time"`, through its `CronScheduler` class. The scheduler is created and then initialized with the `ListenersManager` instance that loaded the listeners, plus an array pairing listener IDs with cron expressions:

```typescript
const scheduler = new CronScheduler();
await scheduler.initialize(listenersManager, [
  { listenerId: "daily_summary", cron: "0 9 * * *" },  // 9am daily
  { listenerId: "weekly_report", cron: "0 9 * * 1" }   // 9am Mondays
]);
```

The expression `0 9 * * *` fires at 9am every day, and `0 9 * * 1` fires at 9am on Mondays.